**Worked example: detection and reporting for a photo-sharing feature built on Anthropic's API**

A US-based company runs a community app on Anthropic's API. Users upload photos and message one another.

**Step 1: Decide whether to run detection.** Deployments where users upload or generate images or videos, or interact with other users, can implement detection on their own infrastructure. This app has both uploads and user-to-user messaging.

**Step 2: Pick an approach.** Custom classifiers tailored to the company's threat model are one route. The company instead looks at vendor and partner solutions, which may be more practical for many organizations. Thorn's Safer provides hash-matching against known CSAM (child sexual abuse material), along with classifiers for novel material and grooming signals. The Internet Watch Foundation (IWF) offers hash lists and a URL blocklist within a suite of services for detecting, blocking and responding to CSAM, which it provides to its member companies.

**Step 3: Set up reporting.** A US-based platform with actual knowledge of apparent CSAM is legally required to report to the CyberTipline run by the National Center for Missing & Exploited Children (NCMEC). The company registers with NCMEC to gain access to the CyberTipline reporting system. Had it operated in another jurisdiction, it would consult local reporting requirements, and INHOPE's directory of national hotlines would be a resource.

**Step 4: Consider logging.** Anthropic's guidance suggests thinking about logging while the program is being built, for the purposes of transparency reporting.

**Step 5: Involve counsel.** Anthropic offers this guidance for information only, and it constitutes neither legal advice nor an endorsement. The company takes its specific obligations to its own legal counsel.